System-added tokens are tokens that Anthropic inserts automatically for system optimizations. They might be included in the number returned by token counting on the Claude API (`messages/count_tokens`), the feature that measures a message before it is sent. A developer is not billed for these tokens, because billing reflects only the developer's own content.